**supplier-quote-request's hard stops and write limits**

The supplier-quote-request skill in Claude for Manufacturing has two hard stops: a revision mismatch and restricted technical data. Both block the work instead of merely warning, neither can be overridden in conversation, and each needs its owner at the plant. The skill also verifies that a supplier-caused flag has been approved, rather than inferring approval from the flag's existence. It writes nothing back to the ERP, so it creates no vendor, no purchase order and no award there.